**Code review: a Docker Compose upgrade script for self-hosted Claude Managed Agents**

A teammate submitted this script, meant to run from the old Compose directory:

```bash
docker compose exec -T postgres sh -c 'pg_dump -U admin -d cma -Fc' > backup.dump
docker compose down -v
cd "<new-directory>" && docker compose up --build -d
```

**Blocking: `down -v`.** The `-v` option deletes the database. Moving this line elsewhere would not help, because the old and new Compose directories control one and the same stack, and `docker compose down -v` wipes the database from either.

**Blocking: the dump is unencrypted.** All session history would land in `backup.dump` as readable text. Pipe it through the `age` encryption tool. If no backup key exists, create it with `age-keygen -o cma-backup.agekey`, then write the public key with `age-keygen -y cma-backup.agekey > cma-backup.agepub`.

**Change: hard-coded names.** Restore `$POSTGRES_USER` and `$POSTGRES_DB` and leave them untouched, and start with `set -o pipefail`.

**Change: no `.env` check.** Confirm that the new directory has its `.env` before stopping the old stack.

These are the corrected commands. Run them one stage at a time and continue only if the backup shows no error:

```bash
set -o pipefail
docker compose exec -T postgres sh -c 'pg_dump -U "$POSTGRES_USER" -d "$POSTGRES_DB" -Fc' \
  | age -r "$(cat cma-backup.agepub)" -o cma_server-<old-version>.dump.age

ls "<new-directory>/.env" && docker compose down

cd "<new-directory>" && docker compose up --build -d
```

Fill in `<old-version>` with the old release's number and `<new-directory>` with the full path of the new archive's `compose` directory. The final command was already correct, and it waits for the server to become healthy.